Adaptive thinking is the form that extended thinking, Claude's reasoning before a final answer, takes on Claude Sonnet 5.5 (model ID `claude-sonnet-5-5`). A request passes `thinking={"type": "adaptive"}`, and the model decides how much to think for that particular request. This mode is also the default on Claude Sonnet 5.5, so leaving out the `thinking` parameter gives the same behavior. In the Anthropic Python SDK, the explicit form looks like this:

```python
response = client.messages.create(
    model="claude-sonnet-5-5",
    max_tokens=16000,
    thinking={"type": "adaptive"},
    messages=[{"role": "user", "content": "Schedule five talks in five slots under these constraints: ..."}],
)
```